A reviewer can compare a plan with its specification line by line when the plan cites the spec's numbered requirements and flagged concerns, as in these lines:

```markdown
1. Add the status endpoint behind existing auth (R1, R2, R3).

The claims-core API rate-limits at 50 rps; the panel must cache (spec concern 3).
```

R1 to R3 are requirements in `spec.md` (the full set runs to R4), and concern 3 is a risk it flagged. The lines come from "Order of work" and "Risks", which sit alongside "Files that change" and "Proof" in the sample `plan.md` for Claude Code plan mode in Claude Academy's AI-native SDLC playbook.